**1,009,371 installs**

A count of 1,009,371 installs, slightly more than one million, appeared in the Claude marketplace on the page of a Claude Code plugin billed as a core skills library for test-driven development, debugging, collaboration patterns and proven techniques. The plugin carrying that number was Superpowers, and the figure is the one its marketplace page showed under "Installs".